**`GET /comments` and `POST /comments`**

`GET /comments` lists the comments on a Notion block. Its `block_id` parameter is required, and it also takes `start_cursor` and `page_size`. `POST /comments` creates a comment and requires the "comment" capability. The notion-api skill in anthropics/claude-tag-plugins gives two bodies for it, the first to comment on a page and the second to reply to a thread:

```
{parent:{page_id}, rich_text}
{discussion_id, rich_text}
```